A language tutoring app keeps notes on each learner's progress so that its agent can pick up where the last lesson ended. The developer hears that memory operations are being blocked in locked-down sandboxes and starts sketching a home-made notes database as a replacement.

The replacement is unnecessary. The app runs on Claude Managed Agents (beta) with a memory store mounted in a cloud sandbox that has `limited` networking, and mounted memory stores keep working there. The memory store restrictions apply only to Claude API calls made from the sandbox.

What the developer does need to look for is sandbox code that changes memory stores by calling `api.anthropic.com`. A script that deletes a departed learner's memory store through the API, for example, fails with a key from any organization. That call moves out of the sandbox, and the mounted store stays as it is.